`x-should-retry` and `retry-after` are response headers that the Anthropic Rust SDK (beta) obeys when retrying Claude API requests, and each controls a different decision. `x-should-retry` is `true` or `false`; when a response includes it, the SDK follows it in place of the HTTP status. `retry-after` states how long the SDK waits before the next attempt. Without `retry-after`, the wait is a short exponential backoff.